A university IT group runs several agent servers, one each for the library, admissions and facilities, all behind a gateway that accepts the same requests as the Claude API. In the gateway's log, every call has the same user ID value, so a developer wrote a rewrite rule that replaces it per department.

Self-hosted Claude Managed Agents has a setting for this. The server puts the label `cma-server`, which is identical on every server, in the request body as `metadata.user_id`. Setting `inference.metadata.user_id` makes the server send an identifier of the operator's choice instead of the label, so each department's server can send its own value.

The setting applies where the server sends the field: calls to the Claude API, Microsoft Foundry, and gateways that accept Claude API requests. The server never sends it to Amazon Bedrock, Claude Models on Google Cloud (Google managed), or gateways with another request format.